Learners who like to watch an idea explained and then read through it get both formats in each lesson of Anthropic's course about Claude, its AI assistant. A video makes the concepts vivid, and written material lets the learner continue to work through them. This pairing of video and text holds across all lessons of Claude 101 on Claude Academy.